Artifact counts fetched for the same day can differ by a few percent when fetched again later, because the data may be revised during the days that follow. A request for a very recent day may fail instead, with an error stating the latest day that can be queried. The usual delay is 1 day, but it depends on the query. These behaviors belong to the `date` parameter of the Claude API's beta Get Artifact Activity endpoint, `GET /v1/organizations/analytics/artifacts`.